**Q: `codeModeWithSandboxEnabled` is true. Code Mode still won't turn on. Why?**

That Claude Desktop on 3P key (since version 19.39161.0) allows the experimental Code Mode in sandboxed Code sessions, but other settings can still block it. Code Mode stays off if you set `allowedWorkspaceFolders`, limit built-in tools, or connect through a gateway, a proxy, or the Claude API.

Also check Claude Code's managed settings on the device and on any SSH host, because they can require a sandbox too. In each file or profile that does, set `allowCodeMode` to `true` under `sandbox`. Before enabling it, keep in mind that Claude's scripts run outside the sandbox in Code Mode, so a misleading web page or file could lead to a script acting with the user's full access.